**Batches feel slow. Could I add the `speed` parameter to hurry one along, or stream tokens so I can watch progress?**

Both ideas end in a validation error. In Claude's Message Batches API, `speed` is unsupported because it controls Fast mode, a feature that tunes synchronous latency, and that has no meaning when requests are processed asynchronously. `stream: true` is unsupported because batch results come back as a single file rather than a stream. Strip both parameters from every request you put in a batch. To follow progress, poll the batch's status and retrieve the results once processing has ended for all requests. Most batches finish in less than 1 hour.